Imagine three active Tunnels API keys and two custom connectors pointing at the domain of a leaked research preview MCP tunnel in Claude Enterprise, one whose banner says "This is a beta tunnel." All five have to go before the irreversible archive, and an Owner handles them in claude.ai. The three keys are revoked first: on the **Tunnels** page, look under **Tunnels API** for **Manage keys**. Both connectors are removed next, in **Organization settings > Connectors**.